Wen, an analyst on an observability team, is building a report on how staff use connected services through Claude in Outlook and Excel. She searches the exported activity for the name of a connector's tool and gets nothing back, although she knows people have used it.

In Claude for M365 telemetry, connector tool names are recorded as `mcp_tool`. This holds in two places: on spans, which are the OpenTelemetry trace records that the add-in exports, and on the `office_agent.*` log records. Wen's query should therefore look for `mcp_tool` in place of the connector tool's own name. On a tool span, the `tool.input` attribute records what Claude passed to the tool, up to the attribute size cap. She should also allow for the few kinds of tool call that have no tool span.